Hana's order-status agent on the Claude API finishes most jobs in a few quick lookups. A teammate suggests adding every limit available, including ones that tell the model how much time or how many tokens remain.

Two of those add little here. A task budget (a token allowance shared across the loop's requests) and a clock (elapsed time shown in the newest message) are signals the model paces itself to, and short tasks with few calls leave it little to pace. The agent in the Claude Cookbook's Latency Optimization guide (November 2, 2026) skipped both for that reason. It kept a timeout, a turn cap on model calls, `max_tokens`, and a last-call message, which tells the model that its next call is its last so that it records its best answer. That same set fits an agent shaped like Hana's.